`read:compliance_user_data` is the scope that Anthropic's claude.com changelog names for retrieving session transcripts through the Compliance API session endpoints. It is used together with the organization's existing Compliance Access Key. The instruction appears in the changelog entry for Enterprise accounts that made Cowork and Claude Code session coverage generally available and listed Claude Science and Claude for Microsoft 365 transcripts as beta.